Claude Mythos 5.2 and Claude Mythos 5.1 have preserved thinking in Managed Agents on two platforms only: the Claude API and Claude Models on Google Cloud (Anthropic managed). Preserved thinking is the feature that determines which thinking blocks from earlier turns a model can use. Claude Platform on AWS lists it for Managed Agents as well, but its seven models include neither Mythos version.